# How to add sub-agents to the company-briefing agent (Claude Agent SDK, Python)

The Agent SDK workshop's guided demo is a Python agent that prepares a briefing on a fictional company. Its Stage 2 introduces sub-agents, which are worker agents that the main agent can hand jobs to.

**1. Flip the second switch.** In `config.py`, leave tools on and enable sub-agents:

```python
ENABLE_TOOLS = True
ENABLE_SUBAGENTS = True
```

**2. Run `./workshop demo` again** from the repo root.

**3. Look for `Task` calls in the console.** They resemble these lines:

```
→ calling Task(subagent_type='researcher', prompt='Find Tinplate Merchant Systems recent product announcements and Q4 financials')
→ calling Task(subagent_type='fact_checker', prompt='Verify: Q4 2025 revenue was $118M, embedded lending launched Feb 2026')
```

The demo's main agent, running on `claude-sonnet-4-6`, has switched from searching to coordinating. The `researcher` digs for information, and the `fact_checker` verifies key claims before they enter the briefing.

**4. Know what the switch changed.** It fills the `agents` option of `ClaudeAgentOptions`, a dict from sub-agent names to `AgentDefinition` objects, and it places `"Task"` in `allowed_tools` next to the research tools. Each `Task` call makes the SDK open a completely isolated conversation that uses the named sub-agent's system prompt, tool allowlist and model. That conversation runs until it finishes, and only its final answer travels back to the main agent.

**5. Test with a harder request.** A simple briefing may not feel much better than it did with tools alone. Try "compare Tinplate and Bucklefern Commerce Holdings on product velocity and financial health." For a request like this, the main agent can start parallel researchers, one for each company, and combine their findings without being buried in raw search results.